Elena wrote a small tool server that drives a headless browser for her QA team and gave it a friendly name starting with "Claude". After an update in July 2026, it would no longer register with her coding assistant.

Her server is a user-configured MCP server in Claude Code, and she had named it "Claude Browser". Claude Code 2.1.205 (July 8, 2026) reserved that MCP server name alongside "Claude Preview", ahead of the rename of a Claude Desktop pane. From that release, user-configured MCP servers could no longer register under either name.

Elena's fix is to rename the server in her MCP configuration, for example to `qa-browser`. Switching to "Claude Preview" would fail in the same way, because Claude Code reserves both names.